**Starting versus listing engagements in Zoom Contact Center**

Starting an engagement and listing engagements use differently spelled paths in the Zoom Contact Center API. The list comes from GET `/contact_center/engagements`, in the plural, under the operation ID `listEngagements`. The request that starts one drops the "s" and goes as a POST to `/contact_center/engagement`. The endpoint inventory in the Zoom plugin's rest-api skill (anthropics/knowledge-work-plugins) summarizes that POST as "Start an engagement" and names it `Startworkitemengagement`.